**Q: I use auto mode in Claude Code. Can I give its classifier my own rules, and make it stop honoring the shell commands I already allowed?**

Both are possible. The `autoMode` setting adds your own allow and deny rules to the auto mode classifier. Its nested key `autoMode.classifyAllShell` turns off the Bash and PowerShell rules in your `permissions.allow` while the auto mode classifier reviews commands.

Placement matters here, because both keys have the scope `User or managed`. They go in `~/.claude/settings.json` or in the managed settings your organization deploys. They don't belong in a project's `.claude/settings.json` or in `.claude/settings.local.json`, so a repository's settings file is not the way to distribute them.